The gap between 4 GiB and `6Gi` can cost sessions during a Kubernetes rollback of self-hosted Claude Managed Agents. The smaller figure is the old chart's server memory limit, and it permanently ends a session whose thread exceeds 512 MiB. The larger figure is the current limit when it hasn't been customized. To avoid the loss, the operator copies the current limit, default or custom, into the old server values file before the redeploy, under `server.resources.limits.memory`.